**Keeping zoom off after a computer use migration**

An integration that never set `enable_zoom` on the beta `computer_20251124` tool ran with zoom off, because that field defaults to `false`. Migrating to the computer use toolset on the Claude API flips the default to on. You have two choices. One is to build zoom into your environment and leave `configs` out. The other, for environments with no zoom handler, is to disable the member in the JSON `tools` entry for `computer_toolset_20260801`:

```json
{"type": "computer_toolset_20260801", "configs": {"zoom": {"enabled": false}}}
```